A length limit such as "three sentences or fewer" belongs in the prompt for a Claude Cowork message sweep, the roundup of unread Slack, Teams and Gmail messages with drafted replies. The limit keeps Claude's drafts in the user's voice and suited to a quick edit-and-send, rather than producing a paragraph that the user would never have written.